# Case Study: Narrowing the Target for a Release-Notes Agent

A small team runs a Claude-powered agent that drafts release notes, guided by an instruction file describing the house format. They start `/claude-api hillclimb`, which repeatedly edits an app and re-scores it on a fixed eval.

**Choosing what to edit.** The opening scope question offers the system prompt, a specific skill or instruction file, tool descriptions, model choice or API parameters (`effort`, `thinking`, `max_tokens`), the agent loop or harness code, or all of these. The answer defines what gets edited each round. The team first replies "whatever moves the target", which is an acceptable answer.

**Drawing the line.** They are still asked what is off-limits, since there is almost always something, such as a tone requirement, a compliance disclaimer or a contractually required tool. The lead remembers that the notes must keep the company's plain, unexcited tone. That section goes on the off-limits list and becomes a hard constraint, even if rewriting it would appear to raise the score.

**Wiring the file.** The instruction file is the likeliest target, so its route to the model must be confirmed. The existing runner appends it to the system prompt, which isolates "is the content good?". In production the agent loads it through skill discovery, and the team suspects that it sometimes goes unread. They want the added question "does the model find and use it?", so the runner is switched to the real discovery path. Either wiring would have been valid for its own question.

**Form of the edits.** The file already holds plenty of prose. Where a worked example, a code snippet or a concrete helper script would guide the model better than another paragraph, that is what gets written, starting with a complete sample release note.